`platform_clearance_workspace_grant_request_set` is an activity type in the Claude Compliance API feed, which is read with `GET /v1/compliance/activities`. It records that a workspace's clearance grant request was created or updated, so one type covers both a new request and a change to an existing one. Besides the `actor` who performed the action, the activity carries three fields of its own: `grant_type`, the clearance grant type; `workspace_id`, the tagged ID of the workspace; and `opt_decision`, which states whether the workspace is opted in or out of the grant.